Adding someone to a Workspace through the Claude API requires the request body to answer two questions: who is joining, and with what role. For the beta Create Workspace Member endpoint, the person is identified by a string User ID, and the role is one of the assignable Workspace roles (the billing role is excluded).

```json
{"user_id": "user_01WxYzAbCdEfGhJkMnPqRsTu", "workspace_role": "workspace_user"}
```

The first answer goes in the parameter `user_id`, the second in `workspace_role`.